A log line that records the status code and URL of a raw response survives the upgrade of the `anthropic` Python SDK from 0.x to 1.x without any edit. Adding `await` to it would be a mistake, even when the result came from an async client and is an `AsyncAPIResponse`.

```python
raw = await client.messages.with_raw_response.create(...)
print(raw.status_code, raw.url)  # no await on either
```

The unchanged, plain attributes of a `.with_raw_response` result are `.headers`, `.status_code`, `.url`, `.request_id`, `.retries_taken`, `.http_response` and `.elapsed`.